No bouquet suggestions have appeared on a florist's site since lunchtime. The developer had just pointed the site's agent, which runs on Claude Managed Agents (beta), at a newer Claude model, and the API accepted the change without complaint. The event stream of every new session, however, contains a `session.error` event.

One possible cause is data retention. A model can carry a data retention requirement, and the workspace has to meet it. The update to the agent can succeed without the required retention, so the problem stays hidden until a session calls the model, which is the moment `session.error` is reported.

Check whether the new model has such a requirement and whether the workspace meets it. This belongs to the access check before any model update, together with confirming that the workspace can use the model and has high enough rate limits for it.